**Hooks, scripts and formats for mobile-first Snapchat ads**

Mobile-first ads on Snapchat involve creative, hooks, scripts and format choices, and one skill in the Claude marketplace on claude.com covers both drafting these and reviewing them. Whether the need is a new script or a review of existing creative, the skill to use in the Snapchat Ads – Automations.app plugin is snapchat-ads-creative-direction.